**The `cp -f` restore line for a corrupted `~/.claude.json`**

The `cp -f` line in Claude Code's corruption output copies a backup over `~/.claude.json`, the file with your account details, MCP servers, and per-project state. It is printed when Claude Code finds a backup. Run it in your terminal; on Windows, use PowerShell. The output also names the backup and says where the corrupted file was saved:

```text
The corrupted file has been backed up to: /home/user/.claude/backups/.claude.json.corrupted.1793664000000
A backup file exists at: /home/user/.claude/backups/.claude.json.backup.1793660400000
You can manually restore it by running: cp -f "/home/user/.claude/backups/.claude.json.backup.1793660400000" "/home/user/.claude.json"
```